A release engineer named Tomasz is used to seeing a comment with progress indicators whenever he mentions @claude on a pull request. After he sets up a review that runs on its own, that comment never appears, and he suspects that the workflow is broken.

The behavior is intended. Claude Code Action creates tracking comments, which show progress indicators, in interactive mode, the mode used when there is no `prompt` input. In v1, automation mode, the mode used when a `prompt` is given, intentionally does not create tracking comments by default, in order to reduce noise in automated workflows.

To get progress tracking on the automated run, Tomasz sets the input `track_progress: true`:

```yaml
- uses: anthropics/claude-code-action@v1
  with:
    prompt: "Review this PR for performance issues"
    track_progress: true
    anthropic_api_key: ${{ secrets.ANTHROPIC_API_KEY }}
```